Diligence and deep research, in the view of Strib Walker, demand a model that reasons effectively over a fully utilized context window. Finance lives in data rooms, multi-year filing sets, transcript archives, and internal research libraries, he noted. Walker, who is Head of Product at the finance AI company Rogo, cited long-context reasoning over such material as one of two reasons Rogo was drawn to Claude, which it integrated in the form of Claude Opus 4.7 and Claude Sonnet 4.6.